**We're building a router that hops between Claude models mid-conversation. Should we strip Claude Sonnet 5.6's thinking blocks before calling a different model?**

Leave them in and keep sending the full history. Thinking blocks written by Claude Sonnet 5.6 carry over to exactly one other model, Claude Opus 5.6. For a request to any other model, the API drops those blocks itself. Claude Sonnet 5.5 is more portable here, since its blocks carry over to several other models, so a router designed around it may expect reasoning to survive hops where it no longer does.

The reason to retain the blocks is the return trip. When your router sends the conversation back to Claude Sonnet 5.6, the model can read its earlier thinking blocks if they're in the history you send.